A team's past incidents already hold its on-call playbooks, so the work lies in extracting them, having them reviewed and gating them, and not in authoring them from a blank page. Anthropic gives this as the point of an invented checkout on-call run built on 41 resolved incidents. The run is the `#checkout-oncall` web-shop example that accompanies the On-Call Kit, its reference implementation for putting Claude in an incident channel.